# Handoff note: retrying the MCP tunnel Helm install

To whoever picks this up tomorrow: our install of MCP tunnels on Claude Platform (research preview) stopped at the setup component, and here is where it stands.

The setup component authenticates to the Tunnels API. It presents an OIDC JWT and exchanges it through our Workload Identity Federation rule. On Helm it runs as a pre-install hook Job, and a failed Job is kept in the cluster for inspection. I read its output with:

```bash
kubectl logs job/mcp-tunnel-setup -n mcp-tunnel
```

**First attempt: the exchange failed.** The candidates are the usual federation ones: subject, audience, issuer, JWKS and lifetime. Ours was the audience. The chart's default is `api.anthropic.com`, with no scheme, while our rule was written for `https://api.anthropic.com`. I set `api.wif.audience` to `https://api.anthropic.com`.

**Second attempt: the exchange worked, then the Tunnels API answered `403`.** That response after a good exchange has two possible causes. Either the rule's scope lacks `workspace:manage_tunnels`, or the rule's service account is not a member of the workspace that holds the tunnel. I added the scope. I could not add the service account to the workspace with my permissions, so that part is yours.

**Before you install again,** clear out the failed attempt. Hook resources are outside what Helm manages, so the old Job has to be deleted by hand:

```bash
helm uninstall mcp-tunnel -n mcp-tunnel
kubectl -n mcp-tunnel delete job mcp-tunnel-setup
```

Copy anything you want from the Job's logs before running the second command.